**Which GitHub credential goes where in Claude Managed Agents (Ruby)**

A session that mounts a repository and also uses GitHub's MCP server gets its credentials from two places. The token for the mounted repository is written on the resource itself: the `github_repository` entry in `resources:` includes `authorization_token: "ghp_your_github_token"`. The MCP server's credential is stored in a vault instead, and that vault is attached with `vault_ids: [vault.id]`. In the Ruby SDK, these arguments are passed together to `client.beta.sessions.create`, along with `agent: agent.id`, `environment_id: environment.id` and `async_tools: {type: "enabled"}`.